**Q: Am I right that Harmonic for Claude runs on Harmonic's own dataset?**

Yes. The Harmonic listing in the Claude marketplace says it uses Harmonic's proprietary data. According to the listing, that data covers millions of companies and the people behind them. Three activities are named for it: searching, enriching and researching startups and companies. The tool names reflect that scope, with `enrich_company` and `search_companies_natural_language` on the company side and `enrich_person` on the people side. The "millions of companies" figure is the listing's own claim, and the listing gives no exact count.